Forgetting `user_profile_id` on a second apply of the Enterprise Frontier Safeguards (EFS) Terraform file, when the first apply for a customer-held Amazon S3 bucket used it, would rename Anthropic's roles and cut off its access. A precondition halts the run before any change, and it does the same for a different `organization_id`. It compares current ids with the original external ID, preserved like this:

```hcl
resource "terraform_data" "first_external_id" {
  depends_on = [aws_s3_bucket.retention]

  input = local.external_id
  lifecycle {
    ignore_changes = [input]
  }
}
```

Passing new `-var` values plus `-replace=terraform_data.first_external_id` overrides the check, but it replaces the roles, leaving the bucket unreachable to Anthropic once "Test setup" has passed.